# Questions and Answers on the Data Engineering Plugin

**How broad is the plugin's skill set?**
The Data Engineering plugin, listed in the Claude plugin marketplace, provides over 30 specialized skills. Their subjects are DAG development, data analysis, dbt integration, data lineage tracing and Airflow deployment. A DAG, or directed acyclic graph, is how Apache Airflow defines a pipeline.

**Does it impose a structure on writing new DAGs?**
It guides authoring through a six-step workflow. The steps, in order, are Discover, Plan, Implement, Validate, Test and Iterate.

**What guards against deploying a broken DAG?**
The workflow comes with built-in validation commands, which are meant to catch errors before deployment. Validate is the fourth step, directly after Implement and before Test.

**Is it useful only for new pipelines?**
No. Teams with existing pipelines on Airflow 2.x can use its dedicated upgrade assistance to migrate them to Airflow 3.x.

**Does warehouse analysis start from nothing each time?**
The plugin keeps a cache of two things: patterns it has discovered, and table-to-concept mappings, which link warehouse tables to the concepts they represent. The marketplace listing claims that repeated analysis gets faster over time as a result.

**How do these features relate across a pipeline's life?**
The guided workflow and its validation commands apply when a DAG is being written, before it is deployed. The cache applies whenever similar warehouse analysis is repeated. The upgrade assistance applies when a pipeline has to move from the 2.x line of Airflow to the 3.x line.